Something extra seems to be riding along with every preorder at a neighborhood bakery. Since the developer let Claude Opus 5.6 check which loaves are left, each request costs more than the customer's message and the function description can explain.

The extra part comes from the Claude API itself. Whenever a request uses `tools`, the API automatically includes a special system prompt that enables tool use, and the developer doesn't write it. Its tokens are added to the normal input and output tokens when the total cost is calculated. On Claude Opus 5.6, with at least one tool and `tool_choice` left at its default of `auto`, the prompt is 285 tokens.

```python
client = anthropic.Anthropic()
response = client.messages.create(
    model="claude-opus-5-6",
    max_tokens=4096,
    tools=[{
        "name": "check_loaves",
        "description": "Get the remaining stock for a bread type.",
        "input_schema": {
            "type": "object",
            "properties": {"bread": {"type": "string"}},
            "required": ["bread"],
        },
    }],
    messages=[{"role": "user", "content": "Any rye left?"}],
)
```

This Python request carries those 285 tokens.